To break down Claude Desktop on 3P spending per client, define a `client` usage tag (beta), set up the export to your collector, and sum the `claude_code.cost.usage` metric by the attribute carrying the tag's value. Values from projects, chats, and sessions all land in one attribute, even though its prefix mentions projects. The name is built as `claude.project.` plus the tag's name, so for this tag it is `claude.project.client`.